**Switching off too much to fix overlapping headers**

A laundry pickup service already instruments its HTTP client, which adds trace headers to every outgoing request. To keep the Anthropic Python SDK from sending them too, the developer set `open_telemetry=False`, and the client's spans disappeared from the dashboard.

That setting turns spans off for the client. The narrower option is `propagation`, which is on by default:

```python
client = Anthropic(open_telemetry={"propagation": False})
```

With it off, the SDK stops sending trace context and baggage headers (baggage is the set of key-value pairs in the W3C `baggage` header) and continues to emit spans. The environment variable form is `ANTHROPIC_OPEN_TELEMETRY_PROPAGATION=false`. Every SDK except C# has this option.

Passing `open_telemetry` in code overrides the `ANTHROPIC_OPEN_TELEMETRY*` environment variables as a whole, so any key that you omit falls back to its default.